# How to look up a Claude Tag channel from its Slack identifiers

When you know a channel by Slack's identifiers, the `find_one_by` argument of the `anthropic_beta_claude_tag_slack_channel` data source in the Anthropic Terraform provider (public beta) accepts them.

1. **Supply the workspace.** Inside `find_one_by`, `slack_workspace_id` is required. Use Slack's identifier for the workspace, the value that appears as `slack.workspace_id` on the channel object. The workspace object's `id` is the wrong value here.
2. **Narrow the lookup to one channel.** The optional `slack_channel_id` takes Slack's identifier for a channel of that workspace, matching `slack.channel_id`. It is not the channel object's `id`. With this argument, `data` holds that channel alone, or nothing when the channel is not set up.
3. **Choose which settings you want.** Set `include_inherited = true` to see what applies in the channel once the settings levels above it are taken into account. Each member of `sources` then names the level that a value comes from. Leaving the argument out, or setting it to `false`, limits `settings` to what the channel itself stores.
4. **Read the result.** The channel's identifier is `id`, which starts with `slch_`, while Slack's identifiers are in the read-only `slack` attribute.

```hcl
data "anthropic_beta_claude_tag_slack_channel" "example" {
  find_one_by = {
    slack_workspace_id = "T0123ABCD"
    slack_channel_id   = "C0456EFGH"
  }
  include_inherited = true
}

output "channel_id" {
  value = data.anthropic_beta_claude_tag_slack_channel.example.id
}
```